**When I create a custom Skill on the Claude API, I assume I must supply a unique title for it. What are the rules?**

Neither part of that assumption holds. The field is `display_name`, and it is optional when you create a custom Agent Skill. Leave it out and the value is derived from the `name` in the frontmatter of the bundle's `SKILL.md` file. Set it yourself and you have up to 255 characters. Uniqueness isn't required either, so two Skills in the same workspace may share a `display_name`. Keep it distinct in your mind from the frontmatter `name`, which is capped at 64 characters of lowercase letters, numbers and hyphens.